After limiting how much the smarter model may say, the engineer behind a home-renovation estimator starts drafting a workaround: a line of prompt text telling that model how much room it has, so that it plans its guidance to fit.

The platform already supplies that information. The estimator relies on the Claude API's advisor tool (beta), where a lower-cost executor model consults a higher-intelligence advisor model. When `max_tokens` is set on the advisor tool definition, the server emits a remaining-tokens budget block in the advisor's prompt, so the advisor shapes its output toward the cap.

```json
{"type": "advisor_20260301", "name": "advisor", "model": "claude-opus-5", "max_tokens": 1500}
```

The cap covers thinking plus text per call, and it can still be reached. In that case the result block carries `stop_reason: "max_tokens"`, and a truncation note is appended to the advice that the executor sees.